Game developer Lucas launches Claude Code and never reaches the prompt. A friend at another studio once got a mere warning when settings failed and kept working, so Lucas is puzzled by what he sees:

```text
Claude Code couldn't reach Anthropic to load your organization's settings (could not connect). <Organization name> requires them before a session can start.
```

His session hasn't started because his organization's settings, including its server-managed settings (the ones Claude Code fetches from the server), have to load first, and Claude Code couldn't load them. The cause in parentheses decides the fix. For `could not connect`, Lucas checks his network connection, asks IT to allow HTTPS to `api.anthropic.com/api/claude_code/policy_limits` and `api.anthropic.com/api/claude_code/settings` if he is on the studio network, and then selects **Retry now** or runs his command again.